**Q: A colleague told me Veeva AI uses Claude under the hood. True?**

True, by Veeva's own description. Veeva's testimonial on Anthropic's Claude for Life Science Teams page defines the product this way: "Veeva AI is industry-specific agentic AI that leverages Veeva's deep applications, data, domain expertise, and Anthropic's Claude." Claude is therefore one of four named ingredients, and the other three come from Veeva: its applications, its data and its domain expertise. The industry in question is life sciences. Veeva called the combination unique and said it allows the company to bring "the transformative promise of AI to life sciences at scale."